**Installed once, or really switched on?**

Marcus leads the platform team at an insurance software firm, where Claude Code already exports OpenTelemetry events to the company's backend. He wants to know where engineers get their plugins and whether those plugins stay enabled afterward.

Two Claude Code events cover these questions. `claude_code.plugin_installed` shows which plugins get installed, and from where. `claude_code.plugin_loaded` is emitted once per enabled plugin at session start, so counting it shows which plugins are active in how many sessions.

Names may be hidden by default. For plugins that are neither built in nor from official-tier marketplaces, `plugin_installed` omits `plugin.name` and `marketplace.name`, and `plugin_loaded` sets both to `third-party`. Marcus gets real names on both events by setting `OTEL_LOG_TOOL_DETAILS` to `1` on the machines that export telemetry.